Bad input and crashed background work are two different problems that an async tool loop for the Claude Messages API reports in the same way. A Python loop catches the first before launching anything:

```python
package = tool_input.get("package")
if not isinstance(package, str):
    return {
        "type": "tool_result",
        "tool_use_id": tool_use_id,
        "content": "Missing input: package",
        "status": "failed",
    }
```

The second surfaces only after the work has raised an exception, whose type and message then go in `content`. Both cases produce a `tool_result` block with `"status": "failed"`.